Sam finishes Claude Code 101 in Claude Academy, and the next sync through the Admin API returns the updated enrollment, meaning Sam's record in that course. To update the row you saved earlier instead of adding another, look it up by the value that persists across changes. The same lookup catches unchanged enrollments that the `updated_at_gte` filter sends back. That value is `id`, written `id()` in the Java SDK and `ID` in Go and C#. Claude Enterprise organizations without HIPAA readiness enabled can read these records.